Jun is trying out a Claude apps gateway on one test machine with an OpenTelemetry collector running beside it over plain HTTP. The gateway starts, but every export fails with `ECONNREFUSED_SSRF`.

Each URL under `telemetry.forward_to` must use `https://`. The one exception is a collector on the gateway's own loopback interface, and it needs `CLAUDE_GATEWAY_ALLOW_LOOPBACK=1` in the gateway's environment. Without the variable, the failure depends on how the address is written:

* `http://localhost:<port>` passes config validation, but the gateway's SSRF guard blocks every export with `ECONNREFUSED_SSRF`.
* `http://127.0.0.1:<port>` or `http://[::1]:<port>` fails boot.

Jun wrote `localhost`, which explains why startup succeeded and exports didn't. He restarts the gateway with the variable set:

```bash
CLAUDE_GATEWAY_ALLOW_LOOPBACK=1 claude gateway --config /path/to/gateway.yaml
```

The exception covers only loopback. A collector on another host still needs an `https://` URL.